The coefficients 298, 409, 100, 208 and 516 turn YUV video into RGB in the Video SDK Windows guide of the partner-built Zoom plugin. With C = Y − 16, D = U − 128 and E = V − 128, red is `(298*C + 409*E + 128) >> 8` and blue is `(298*C + 516*D + 128) >> 8`. Green is the only channel that uses both chroma terms:

```cpp
int G = (298*C - 100*D - 208*E + 128) >> 8;
```

The guide's code comment labels these integer formulas as the BT.601 conversion.